Does the model in your request decide which returned thinking blocks it can reuse? It does if the model ID is `claude-haiku-5-5`, `claude-sonnet-5-5`, `claude-sonnet-5-6`, `claude-opus-5-5`, `claude-opus-5-6`, `claude-mythos-5-1`, `claude-mythos-5-2`, `claude-fable-5-1` or `claude-fable-5-2`. A thinking block carries Claude's reasoning from a prior turn, and these nine models all support the stable Claude Platform feature that governs its reuse: preserved thinking.